A series of results with `num_turns` equal to `0` and nothing in `result`, followed by one with content, has a specific cause in the Python Agent SDK. Several background tasks completed at nearly the same time, and Claude Code handled their notifications in one turn instead of one turn apiece. With three such notifications, the first two results are empty and the third holds the combined answer. Each is still its own `ResultMessage`, yielded in order, with `origin["kind"]` equal to `"task-notification"` on SDK 0.2.137 or later, where `origin` exists.